# Design note: model-specific instructions through PostModelSwitch

**Goal.** An organization wants Claude Code sessions on Opus models to hand implementation work to subagents, and it does not want to edit the CLAUDE.md file in every project.

**Approach.** The `PostModelSwitch` hook event, which requires Claude Code v2.1.251 or later, runs after the session's model changes and is intended for this kind of per-model guidance. Text that the hook prints to stdout on exit 0 reaches Claude with the next request after the switch.

```json
{
  "hooks": {
    "PostModelSwitch": [
      {
        "matcher": ".*opus.*",
        "hooks": [
          {
            "type": "command",
            "command": "echo 'On Opus, delegate implementation work to subagents and keep this conversation for planning and review.'"
          }
        ]
      }
    ]
  }
}
```

**Matching.** The rules are those of `PreModelSwitch`. Claude Code tests the matcher against the canonical name of the model that the session switched to, so the regular expression above catches any Opus model.

**Coverage.** Four kinds of change trigger the hook: a switch requested by the user or a client, an automatic model fallback that changes the session's model, a setting such as `opusplan` entering or leaving plan mode, and Claude Code restoring the model on session resume.

**Known gap.** No PostModelSwitch hook runs when a model from a fallback model chain serves a turn. The session's model is unchanged in that case, and the substitution ends after one turn.

**Out of scope.** This design cannot prevent a switch, since the model has already changed when the hook runs.

**Verification.** Run `/model opus` from a Sonnet session, then ask Claude what guidance it has about the current model.